Sam, a backend developer, had switched off Claude's remembering a while ago in the Claude Desktop setup that ran on his company's cloud provider. After the move to Claude Enterprise, his teammates' notes came over and his didn't. He went back and switched remembering on again, expecting the notes to follow.

They won't. In organizations where Anthropic has turned on memory migration, Claude Desktop looks at the **Use memory in sessions** toggle in **Settings > Your Claude** in Claude (third-party), the app on the cloud provider. If that toggle is off when the copy runs, Claude copies no memory for that user and doesn't try again, even if the user turns the setting on later. Anyone who wants the automatic copy needs the toggle on before Claude Desktop runs it.